Among the items on an upgrade checklist for Claude API version `2026-10-21`, one involves no programming at all. It matters only to projects that track which license each dependency uses, and the work is editing the entries for the Claude API SDK or the `ant` CLI. That item is the license change: starting with the first releases that use `2026-10-21`, the SDKs and the CLI are under the Apache License, Version 2.0, in place of the MIT License that earlier versions keep.